The link was correct and the page loaded, but the developer of a pottery-class scheduling assistant finds nowhere to enter his Azure key. He starts drafting a support request saying the feature is broken.

He is looking for **Encryption keys**, the section of the Claude Console where Claude Platform organizations register a customer-managed encryption key (CMEK) such as one in Azure Key Vault. It sits on the Data retention page:

```text
https://platform.claude.com/data-controls/retention#encryption-keys
```

When the section isn't showing, open the dropdown menu at the top of the page and select **Organization**. **Add key** is found under **Encryption keys**.

That dropdown menu is used again later, when a workspace is selected from it to attach the key, a step that can't be undone. The setup assumes CMEK is turned on for the organization and that he is an Organization Admin.